# Exercises: predict the resolved `injection_location` in Claude Managed Agents

An `environment_variable` credential in a Claude Managed Agents vault shows up in the sandbox as an opaque placeholder, which is swapped for the real secret when a request leaves. Its `injection_location` object, `{header: bool, body: bool}`, says where the swap happens. Predict each API outcome, then read the answer.

**1. A create request has no `injection_location` field.**
Both `header` and `body` are enabled.

**2. A create request sends `"injection_location": {"header": true}`.**
The credential is header-only. Once the object is present on create, a missing field defaults to `false`.

**3. The credential from exercise 1 is updated with `{"body": false}` while a session is running.**
Updates merge field by field, so `header` stays `true` and `body` becomes `false`. The session sees the change on its next operation.

**4. The credential from exercise 2 is updated with `{"header": false}`.**
The API returns 400. The `body` field is already `false`, and a credential must keep at least one location enabled, on create and on update alike.

**5. A request sends `"injection_location": null`, or `{"header": true, "body": null}`.**
Both return 400. An explicit `null` is rejected for the object and for either field; leave it out instead.

**6. With the header-only credential, the agent's code writes the placeholder into a JSON request body.**
The placeholder is not replaced, and it is not removed either. The third-party service receives the literal opaque string in that body.

To check a prediction against the live API, read the response: it always contains both `header` and `body` with their resolved values.